**`unsupported_request_behavior` spellings across SDKs**

`unsupported_request_behavior` is the Python name of a creation option on the SDK thread helper for Claude message threads (beta). Its `continue_unthreaded` value makes the helper drop `thread` after a `thread_unsupported_request` error. Other languages write the pair like this:

| Language | Option | Value |
| --- | --- | --- |
| TypeScript, PHP | `unsupportedRequestBehavior` | `continue_unthreaded` |
| Java | `unsupportedRequestBehavior` | `CONTINUE_UNTHREADED` |
| C# | `UnsupportedRequestBehavior` | `ContinueUnthreaded` |
| Go | `UnsupportedRequestBehavior` | `BetaMessageThreadUnsupportedRequestBehaviorContinueUnthreaded` |
| Ruby | `unsupported_request_behavior` | `:continue_unthreaded` |